**Q: Is there an Apple-native way to call Claude from Swift, or do I have to learn a separate client interface? Which OS versions would it cover?**

Anthropic released a Swift package in beta on June 9, 2026 that plugs Claude into Apple's Foundation Models framework. It adds Claude as a server-side `LanguageModel`, so you call it through `LanguageModelSession`, the same API used for Apple's on-device model. Claude runs server-side in this setup, not on the device.

The platforms named at release were iOS 27, macOS 27, visionOS 27 and watchOS 27 (beta).